**Q: Can a token I send in a user message count as temporary? My Claude Managed Agents agent needs it for one command early in the session, and then the conversation moves on.**

The conversation moves on, but the token stays. Any secret written into a Managed Agents user message or system prompt is durably persisted and can be read through the API for the whole life of the session, however briefly the agent needed it. Neither place is a safe way to hand over credentials.

In a cloud environment, look first at a vault `environment_variable` credential, which gives the agent's shell an opaque placeholder instead of the real value. When that doesn't fit, as in a self-hosted sandbox, declare a custom tool and make the authenticated call from your own process.